Neither the shape of a Slack ID nor any field on the returned object separates one kind of conversation from regular channels in the beta Claude Tag API for Claude Enterprise. After Claude has been used in it, the conversation is listed, has its own ID, and is readable like a channel. An integration learns what it is from the error message of a change that the API refused. That message identifies the conversation as a group direct message.